**Encrypting workspace data with your own key**

Three consequences come with using your own key for an Enterprise Frontier Safeguards workspace (beta, Claude Platform). The attachment can't be reversed. Some features get turned off. And if the workspace is already handling traffic, up to a day can pass after saving before the key is in effect. To proceed, create the customer-managed key in your key management service, register it with Anthropic, and then pick it in the Claude Console under **Encryption key**.